An operations manager at a travel company knows her rebooking rules, exceptions, and customer habits in detail. What she lacks is a path from that knowledge to a working assistant that can face real customers, and she would like to begin by explaining the goal in ordinary sentences.

Cresta Conductor is made for that starting point. It is a natural language agent builder that helps teams turn complex business context into production-ready agents. The user describes what they want to build. Conductor then guides the work from a grounded blueprint through implementation, evaluation, and optimization. To carry out the open-ended development work along the way, Conductor uses the Claude Agent SDK as a general-purpose harness that gathers context, uses tools, writes and runs code, and adapts based on the results.